A tech lead leans on subagents and workflows in Claude Code to review a large monorepo. She already lengthened how long her own chat keeps its cached context, and now she wants the delegated work treated the same way.

Claude Code sets the prompt cache's time to live (TTL), the idle period after which cached content expires, separately for two buckets of requests. Subagents, workflows, in-process teammates, forks, compaction, and session titles sit in the "everything else" bucket, outside the main conversation. That bucket has its own pair of controls: the `subagentPromptCacheTtl` setting and the `CLAUDE_CODE_SUBAGENT_PROMPT_CACHE_TTL` environment variable.

```bash
export CLAUDE_CODE_SUBAGENT_PROMPT_CACHE_TTL=1h
```

Each takes `5m` or `1h`, and Claude Code ignores anything else. Both need Claude Code v2.1.242 or later. Despite the word "subagent" in their names, they cover the whole bucket, not only subagents.